`path`, `url` and `error` should reach the Claude API without any escaping meant for display. These are fields of download entries in `browser_state.state_changes`, used by the browser use tool (`browser_toolset_20260801`). While rendering an entry as text for Claude, the API puts double quotes around each of the three values and escapes any double quote or backslash found inside. An application must not pre-escape them, since the API already performs that step.